**`option can't be sent to Claude Code` (TypeScript Agent SDK)**

`option can't be sent to Claude Code` is an error message from the TypeScript version of the Claude Agent SDK. It concerns `Options`, the set of settings that an application passes to the SDK, and the message names the particular option at fault. To resolve it, read which option the message identifies and correct that entry in `Options`.